Dana handles departures at a software consultancy. A developer leaves today, and he ran Claude Code on several servers through Claude Desktop's SSH sessions. Dana's draft checklist has her chasing his Claude login on each server.

Removing the member from the Claude organization ends all of his sign-ins to it, including those on remote machines. Where she removes him depends on how membership is managed. Normally she removes him at claude.ai under **Organization settings > Members**.

If the company's identity provider manages membership through SCIM, which syncs members from the provider to Claude, she removes him in the identity provider instead. There she can delete him, deactivate him, or take him out of every group mapped to a role. With the group route, it has to be every such group. Afterward she checks on the **Members** page that he is gone.